**Memo to a new teammate: why our agent file contains no tokens**

You asked why our Claude Managed Agents definition lists a Slack MCP server and carries no token for it. An MCP server is an external tool server that the agent calls. In Managed Agents, the agent only declares that server's name and URL, and the authentication lives in a separate object called a vault. A vault holds credentials, and every MCP OAuth credential states which server it serves in a field called `mcpServerUrl`, for instance `https://mcp.slack.com/mcp`. A session receives those credentials when the vault is attached to it.

In the Java SDK (`com.anthropic:anthropic-java`), all of this sits in the beta namespace, on two levels. `client.beta().vaults()` has `create` and `archive` for the vault itself. One step down, `client.beta().vaults().credentials()` has `create` and `update` for the vault's contents.

Making a vault takes a display name and metadata:

```java
var vault = client.beta().vaults().create(VaultCreateParams.builder()
    .displayName("Alice")
    .metadata(VaultCreateParams.Metadata.builder()
        .putAdditionalProperty("external_user_id", JsonValue.from("usr_abc123"))
        .build())
    .build());
```

The result's `vault.id()` begins with `vlt_`, as in `vlt_01ABC...`. You will hand that value to `credentials().create` when you add a token and to `vaults().archive` when you retire the vault. You also pass it to `.addVaultId(...)` when a session starts:

```java
var session = client.beta().sessions().create(SessionCreateParams.builder()
    .agent(agent.id())
    .environmentId(environment.id())
    .asyncTools(BetaManagedAgentsSessionAsyncToolsEnabledParams.builder().build())
    .addVaultId(vault.id())
    .build());
```

Here `agent` and `environment` were created earlier, during setup. If you go looking for Alice's Slack token, check the vault that her session attaches, because the agent object does not hold it.